**A default to change before Anthropic uses the key**

Left at Google Cloud's defaults, a project does not log Anthropic's use of a Cloud KMS key serving as Claude's customer-managed encryption key (CMEK). Cloud Logging captures that use once the Data Read and Data Write types of Cloud KMS Data Access audit logs are enabled. Two other conditions belong on the same checklist. The Cloud KMS API is on, and somebody can create key rings and keys and set their IAM policy, which `roles/cloudkms.admin` or equivalent rights allow.